To add a community legal skill to a working environment, a user of Anthropic's legal-builder-hub plugin takes it from a registry, and two checks apply before the skill runs: a license gate and a check against the allowlist, the plugin's admin-controlled `allowlist.yaml` file. The command that performs the installation is `/legal-builder-hub:skill-installer`, found in the anthropics/claude-for-legal repository on GitHub.